**Questions and answers: what can accompany a prefill in a Claude Messages API request?**

*Which requests does this cover?* It covers requests whose last entry in `messages` is an `assistant` message that you wrote. That text is a prefill, and Claude continues from it. Only Claude 4.5 and earlier models accept one, provided the model isn't retired on the platform you use. Claude Opus 4.5 is deprecated and Claude Sonnet 4.5 is retired on Anthropic-operated platforms.

*Can my prefill finish with a space or a line break?* No. On Claude 4.5 and earlier models, trailing whitespace makes the API return a 400 error. Send `Summary:` rather than the same word with a space after the colon.

*Can I prefill and also enforce a JSON schema?* No. Structured outputs, which hold a response to a schema, are configured in `output_config.format`. Setting that field in a prefilled request to a Claude 4.5 or earlier model gives a 400 error.

*How do I tell those two 400 errors apart?* Read the error's `message`, which states the cause in each case.

*Does extended thinking fail in the same way?* It doesn't fail at all. With a prefill present and `thinking.type` set to `enabled`, a request to a Claude 4.5 or earlier model goes through without an error. The API handles it as if thinking were off, and no `thinking` block appears in the response.

*What do I send to a model that rejects prefills?* All other models return a 400 error for a prefill. Make a `user` message the final entry in `messages`. Then pick a replacement according to the result you want, such as structured outputs for schema-shaped JSON or a system prompt instruction for another format.